**Changing a member's role through the Claude API**

Each member of an organization holds an organization role, and the Claude API's beta organization reference includes an endpoint, Update User, for changing that role. The call is `POST /v1/organizations/users/{user_id}` against `https://api.anthropic.com`. The single path parameter, `user_id`, is a string holding the ID of the User whose role should change.

The request body carries one field, `role`, which names the new role. Five values exist for it: `"billing"`, `"claude_code_user"`, `"developer"`, `"managed"` and `"user"`. No organization accepts all five, because the valid set follows from the organization's type.

- Console and API organizations take `user`, `developer`, `billing` and `claude_code_user`. The `admin` role is absent from that list because it cannot be assigned through the API.
- Claude Enterprise organizations take only `user` and `managed`. Moving someone to `managed` needs two scopes: `write:members` and, on top of it, `write:rbac_groups`.

The only value shared by both organization types is `user`. A request that sets `developer` belongs to a Console or API organization, and a request that sets `managed` belongs to a Claude Enterprise organization. Code that manages members across both kinds of organization therefore has to know the type before it picks a role to send.